**A default for small interface changes**

A layout that has shifted slightly, a button with a new label and a menu that has been reorganized are all differences a replayed workflow may meet. Anthropic says one playback setting for recorded Claude computer use demonstrations copes gracefully with these three. It instructs Claude to treat the recording as a guide and adjust to whatever has changed in the interface. The company's May 13, 2026 best-practices article on computer and browser use recommends it as the best default for most use cases and names it Adaptive mode.